**Q: Alert rules for a Claude Code self-hosted runner that stops polling?**

Use two rules against the runner's Prometheus metrics:

```promql
claude_code_self_hosted_runner_last_poll_age_seconds > 60

rate(claude_code_self_hosted_runner_poll_errors_total[5m]) > 0
```

`claude_code_self_hosted_runner_last_poll_age_seconds` is the number of seconds since the runner's last successful poll, and a value over 60 deserves an alert. `claude_code_self_hosted_runner_poll_errors_total{error_kind}` is a cumulative count of failed PollWork calls, split by kind: `transport`, `timeout`, `5xx`, `429`, or `4xx`. All five series exist from process start, so you don't have to wait for a first failure before they appear. The error counter also catches polls that fail from the very start. Self-hosted environments are in public beta on Team and Enterprise plans.